Higher quality at lower cost and latency can come from using fewer subagents, provided the agent receives context and tools progressively, seeing them in full only when it needs them. Diane Sarkis made that argument for developers who build agents in Claude Platform. Her piece, which also covers when and how to migrate an existing design, appeared from Anthropic on October 22, 2026 under the title "Building agents: When to fold subagents into your main agent loop."